**I assumed Claude Code would complain if I made a typo in my output style's header. It loaded without a peep, so the file must be fine, right?**

Not necessarily. A custom output style in Claude Code is a Markdown file that starts with YAML frontmatter, and two kinds of mistakes in that block still let the style load. If you misspell a field name, Claude Code ignores that field and raises no error. If the YAML is broken badly enough that it doesn't parse, the style is still loaded, but under its file name and with none of its fields set, so values such as `name` or `keep-coding-instructions` are lost. To view the parse error, run:

```bash
claude --debug
```

For spelling mistakes, compare your fields against the four valid ones: `name`, `description`, `keep-coding-instructions`, and `force-for-plugin`.